`pia-generation`, the Privacy Impact Assessment skill in the privacy-legal plugin of anthropics/claude-for-legal, tells Claude what to do when an output's destination looks outside the privilege circle. Claude is to flag it and offer three options: (a) the privileged version for legal only, (b) a sanitized version for the broader channel, or (c) both. The skill rules out silently applying a privileged header and then helping paste the document somewhere the header won't protect it.